A teammate reviewing a pull request at a weather data startup asks whether the Kubernetes manifests that expose the forecast server to claude.ai can ship unchanged, since they came from the vendor.

Anthropic's Helm chart steps for the MCP tunnel stack in Claude Enterprise produce a reference deployment. Adapting it to the organization's security requirements is your responsibility, so the team still has to review it.

Several controls are available for that work. Rendering the chart with `helm template` to `rendered.yaml` lets the team confirm that each `image` has a verified digest. An `allowed_ips` list under `upstream` in `values.yaml` limits the addresses that the proxy can reach. The chart's NetworkPolicy blocks ingress to the pods only when the cluster's network plugin enforces it, which matters because the proxy doesn't authenticate its caller.